Progress reports from an MCP server stay invisible to the agent during one kind of long call in Claude Managed Agents with async tools (beta). The event stream offers nothing special for it either: it has the ordinary MCP tool call events, and `agent.mcp_tool_result` appears only at the end of the call. All the while the thread holds the `running` status and accumulates runtime. These traits describe a running MCP Task.